**Q: My understanding is that if the agent edits a memory file locally and the same file also changed on the server, `EnvironmentWorker` keeps the server's copy. Correct?**

Correct. The Python SDK's `EnvironmentWorker`, which syncs memory stores in the claude-quickstarts docker-memory demo, reconciles the local memory directory with the server one file at a time. Three cases come up:

- A file changed only locally is uploaded.
- A file changed only on the server is downloaded.
- A file changed on both sides is a conflict, and the worker takes the server version with a warning.

Because the decision is made per file, a conflict on one file resolves in the server's favor while local-only changes to other files still upload.